# Specification: a minimum-length lookup for a Claude model router

A router that sends requests to several Claude models should know whether a prompt is long enough for prompt caching, the mechanism that reuses a prefix marked with `cache_control`. The threshold is set per model version, so the lookup must use the exact version and never the family name. This Python table covers the Opus, Fable and Mythos models, keyed by display name:

```python
MIN_CACHEABLE_TOKENS = {
    "Claude Fable 5.2": 512,
    "Claude Fable 5.1": 512,
    "Claude Fable 5": 512,
    "Claude Mythos 5.2": 512,
    "Claude Mythos 5.1": 512,
    "Claude Mythos 5": 512,
    "Claude Mythos Preview": 2048,
    "Claude Opus 5.6": 512,
    "Claude Opus 5.5": 512,
    "Claude Opus 5": 512,
    "Claude Opus 4.8": 1024,
    "Claude Opus 4.7": 2048,
    "Claude Opus 4.6": 4096,
    "Claude Opus 4.5": 4096,
    "Claude Opus 4.1": 1024,
}
```

**Requirement 1: no interpolation.** Claude Opus 4.1 has a lower threshold than Claude Opus 4.5, and Claude Mythos Preview needs four times as many tokens as Claude Mythos 5.

**Requirement 2: platform scope.** One table serves the Claude API, Claude Platform on AWS, Claude Models on Google Cloud (Google managed) and Claude in Microsoft Foundry, for whichever models each offers. It must not be assumed for Amazon Bedrock (`bedrock-mantle`). AWS operates that platform, and the Bedrock prompt caching documentation supplies its minimums, its failure behavior and the names of its usage fields.

**Requirement 3: availability is a separate check.** An entry in the table says nothing about whether a model can be called. Claude Opus 4.1 is retired and Claude Opus 4.5 is deprecated on the Claude API and the other Anthropic-operated platforms. Retirement dates on Amazon Bedrock and Claude Models on Google Cloud (Google managed) follow those platforms' own schedules.